Marcus runs a Model Context Protocol (MCP) server that hundreds of colleagues authorize through an interactive sign-in every day. When he hears that the protocol gained a proposal for programs to authenticate without a person, he worries that his users' sign-in will have to be reworked.

The MCP proposal in question is SEP-1046, created on 2025-07-23, and it was described as fully backward compatible. It introduced the OAuth client credentials flow as a new authorization flow for machine-to-machine scenarios and did not alter the existing flows. Nothing in this proposal changes how his colleagues authorize. If Marcus later wants an unattended job to connect, client credentials is the added flow for that purpose. Protocol changes made after SEP-1046 was finalized are not recorded in it, so he should check the current MCP specification's changelog for those.